**Q: I'm drawing a tree of background tasks. I need to know who launched what, which run of a resumed task I'm seeing, and each subagent's type. What's available?**

Version 0.3.292 of the TypeScript Claude Agent SDK added `parent_task_id` to `task_started` events and `background_tasks_changed` entries; it names the subagent task that launched a task. For runs, it added `run_id` to background task events and `origin.runId` to task notifications, so a host can tell a resumed task's runs apart.

Version 0.3.293 then added `subagent_type` to `background_tasks_changed` task entries, which lets hosts name each subagent's type without pairing with `task_started`. That field is optional.